Reviewing an agent's security notes on his image decoder, a C library maintainer finds long paragraphs but no quick way to see which input reaches which buffer, or how serious each risk is. Tables with fixed columns solve that, and the Claude Cookbook vulnerability detection agent (April 22, 2026, Python Claude Agent SDK, `claude-opus-4-7`) defines three of them in its threat-model schema:

```markdown
## 2. Assets
| asset | description | sensitivity |
## 3. Entry points & trust boundaries
| entry_point | description | trust_boundary | reachable_assets |
## 4. Threats
| id | threat | surface | asset | impact | likelihood |
```

Assets are rated by sensitivity, each entry point lists the assets it can reach, and each threat gets an id, impact and likelihood. On a real repository, the entry-points table is what would be partitioned across parallel bug-finding agents. The maintainer pastes these headers into his prompt, working only on code he is authorized to assess.